# Checklist: moving a Claude workload to another cloud platform

A team that runs US-only inference on the first-party Claude API and is considering another platform should check these points before reusing its cost model.

**1. Record what the setting costs today.** On Claude 4.6 and later models, `inference_geo: "us"` puts a 1.1x multiplier on every token category: input, output, cache writes and cache reads. Claude Haiku 5.5's higher rates for prompts over 100,000 tokens are multiplied too. Global routing, the default, costs the standard price.

**2. Find the destination's rule.**

| Destination | US-only pricing |
| --- | --- |
| Claude Platform on AWS | 1.1x applies |
| Claude Models on Google Cloud (Anthropic managed) | 1.1x applies |
| Claude in Microsoft Foundry | 1.1x on US Data Zone Standard deployments |
| Claude Models on Google Cloud (Google managed) | Independent regional pricing |
| Amazon Bedrock | Independent regional pricing |

The last two platforms are partner-operated, so use their own price lists.

**3. On Foundry, choose the deployment type.** A deployment hosted on Azure can use US Data Zone Standard, which keeps inference inside the United States. It is the counterpart of `inference_geo: "us"` on the Claude API and carries the same 1.1x.

**4. List any older models.** Models before Claude 4.6, such as Claude Opus 4.5, have no `inference_geo` support and are always billed at standard prices. Sending the parameter to them returns a 400 error.

**5. Recheck fast mode prices.** Fast mode is the premium option for faster output. For Claude Opus 5.6, Anthropic's rate of $8 input and $40 output per million tokens holds on Claude Models on Google Cloud (Anthropic managed). On the Google managed offering, Google Cloud sets fast mode prices, the Opus 5.6 price included.